Someone reviewing a worker's boot script should be able to tell at a glance why it calls the Claude API. A request limited to one token leaves room for doubt: it could be a prompt cache warm-up, or it could want a very short answer. A request that allows no output at all can only be there to write the cache. That clarity of purpose counts among the reasons for pre-warming with `max_tokens: 0` instead of `max_tokens: 1`.